A build engineer's team installs Python packages from an internal mirror. His colleague, working from home, has no mirror and wants the public index. Both need to build the same helper container and want to know how to point it at their package source.

In Anthropic's openshell-policy quickstart, that helper is the ops container, which holds the NVIDIA OpenShell CLI, the prover, `ant` and agentpolicy when the OpenShell gateway runs in Docker. It is built with:

```sh
make ops-image
```

The build installs hash-locked packages, so each package is pinned to a recorded hash. Two settings control where those packages come from. `PIP_CONF` names a package mirror, which suits the build engineer. `PUBLIC_INDEX=1` allows PyPI, which is what his colleague sets.